**What thinking config does `drop_block` need on Claude Haiku 5.5?**

Adaptive thinking:

```
thinking: {"type": "adaptive"}
```

`drop_block` is the `prefix_mismatch_behavior` value that drops replayed `thinking` blocks after a history edit instead of rejecting the request. It depends on `block_binding`, and on Claude Haiku 5.5 `block_binding` works only with adaptive thinking. A request that sends `block_binding` together with `thinking: {"type": "disabled"}` is a 400, so `drop_block` isn't available with thinking off.

Disabled thinking has its own limit on this model: Claude Haiku 5.5 accepts `{"type": "disabled"}` only at effort `high` or below.